Cainex combines agents with deterministic checks to read medical records and generate the codes that direct hospital billing. Anthropic's "The Claude Code guide for startups" (August 20, 2026) presents it as a particularly illustrative example of that combination. Co-founder and CTO Uriah Israel explained the stakes: "In medical coding, a wrong code isn't a typo. It's a billing and compliance event. That one fact governs how we build."